Each social post design needs a Canva template to start from, and choosing it is normally a one-time job per session; the exception is a posting calendar that mixes asset types. Owners on Canva Pro or Teams are shown the top 3 matches from `GET /v1/designs?ownership=any&query={template name}` and confirm one ahead of generation. For Enterprise accounts, the lookup is `GET /v1/brand-templates` filtered by asset type. This is the "Resolve template" step, the first in the row loop of canva-creator, a skill in Anthropic's small-business plugin.